**`/.well-known/oauth-protected-resource/mcp`**

`/.well-known/oauth-protected-resource/mcp` is the well-known path of the protected resource metadata for an MCP (Model Context Protocol) endpoint at `https://your-server.example.com/mcp`. The trailing `/mcp` is the endpoint's own path component, appended to the base well-known path. A developer checking OAuth discovery for a Claude connector whose endpoint has that path requests it from a public network like this:

```bash
curl -i https://your-server.example.com/.well-known/oauth-protected-resource/mcp
```